The request hung until the client gave up. A developer at a sports analytics company was removing last season's scouting project from claude.ai, and with no response in hand she couldn't tell whether sending the request again was safe.

Repeating it is the right move. For a project in the new projects experience, a Compliance API Delete project call that times out or returns a 5xx response should be repeated with backoff, meaning longer waits between attempts. The exception is a response with the `x-should-retry: false` header, which means the call is not repeated.

Several calls can be normal for a project with many sessions, and a 503 with no error code can follow the deletion of some sessions, which stay deleted. A 200 means the project is gone. Her Claude Enterprise organization's Compliance Access Key needs `delete:compliance_user_data` for the call.